Extended thinking brings no rules of its own for thinking blocks, summaries, signatures or billing. All four work the same way they do for any thinking on Claude Platform. What sets this deprecated mode apart is the token budget, sent on the Messages API as `budget_tokens` with `thinking.type: "enabled"`, for earlier models such as Claude Haiku 4.5 and Claude Opus 4.5. Claude 4.7 and later models reject that setting with a 400 error.